**Memo to new teammates: how our Ruby services stream Claude replies**

Welcome to the project. Our recipe assistant displays Claude's answer as it is written, so you will meet streaming code in your first week. We use the Anthropic Ruby SDK to call the Claude API, and these are our conventions.

**Open streams with `client.messages.stream`.** Pass it `model:`, `max_tokens:` and `messages:`. It hands back a stream object, and the helper methods on that object do the reading. Do not try `client.messages.create(..., stream: true)`, which raises `ArgumentError`. If you see that exception from such a call, change the method to `client.messages.stream(...)`.

**Display first, record usage second.** We want the user to see the text live, and we want the final output token count in our logs. One stream supplies both:

```ruby
stream = client.messages.stream(
  model: :"claude-opus-5-6",
  max_tokens: 64000,
  messages: [{ role: "user", content: "Suggest a soup for a cold evening" }]
)

stream.text.each { |text| print(text) }

message = stream.accumulated_message
puts message.usage.output_tokens
```

The `stream.text` loop prints the pieces of the reply. After it, `stream.accumulated_message` returns the message once the stream has ended, and `usage.output_tokens` is read from that message. Keep the lines in this sequence, since a consumed stream leaves `stream.text` with nothing to yield.

**Use the beta namespace for beta features.** If your ticket calls for a beta feature on a streamed request, call `client.beta.messages.stream(..., betas: [...])` and list the betas in the `betas:` array. That stream has the same helpers as the one from `client.messages.stream`, so the display loop and the usage lines above carry over.